# How the `ant` CLI Loads Local Files with `@file` References

The Anthropic CLI, `ant`, exposes Claude API resources as shell subcommands. Request data reaches it in three ways: plain scalar flags, structured flag values (relaxed YAML or strict JSON passed to a flag such as `--message` or `--agent`), and a JSON or YAML body on stdin.

An `@file` reference is a string that begins with `@` and names a local file. When such a string appears in a stdin body or in a structured flag value, `ant` replaces it with the contents of that file. The value should be quoted:

```yaml
system: "@./prompt.txt"
```

## Encoding

Binary files are base64-encoded automatically. Two prefixes override the automatic choice:

| Prefix | Treatment of the file |
|---|---|
| `@file://` | forced to text |
| `@data://` | forced to base64 |

## Strings that really start with `@`

Some values begin with an at sign and have nothing to do with files, for example an agent named `@helper`. In a stdin body or a structured flag value, the literal character is written as `\@`, and the string is either left unquoted or wrapped in single quotes:

```yaml
name: '\@helper'
```

## Flags built for paths

A separate group of flags expects a file path by design. `--file` on `ant files upload` is one of them, and it accepts the bare path with no `@` in front:

```sh
ant files upload --file ./scan.pdf
```

The difference lies in what the field holds. An `@file` reference fills a field that carries content, such as a system prompt, whereas `--file` already means "a path on disk".